Scheduled tasks in Claude Cowork run remotely. They work with your connectors and with the files saved to your Claude account, and they keep to their cadence even when your computer is asleep or the Claude Desktop app is closed. There is one exception: if you pick a folder for the task to work in, it runs only while your computer is awake and Claude Desktop is open.